During testing, a wedding-venue booking agent worked well: it asked before releasing an expired date hold through an MCP tool, and the developer approved from a terminal. On its first unattended night, the run was still unfinished at breakfast.

A scheduled deployment in Claude Managed Agents (beta header `managed-agents-2026-04-01`) creates sessions from a cron schedule, and no client is attached when a run fires. A tool call pauses for approval under `always_ask`, the default for MCP tools, or under `auto` when no determination is reached. Unanswered, the run waits indefinitely.

The answer has to come from a handler for the `session.status_idled` webhook. One exception applies. If the deployment sets `async_tools` to `{type: "enabled"}`, which changes how a client answers calls, that webhook might not fire for such a call. The backend should then also list the events of `running` sessions to find waiting calls.